**Q: Can I keep `forceLoginOrgUUID` and add `allowedAdminConsoleOrgUUIDs` next to it, just to be thorough?**

No, having both defeats the purpose. As long as `forceLoginOrgUUID` appears in the managed settings, Claude Code disregards `allowedAdminConsoleOrgUUIDs` completely. You'd be left with the `forceLoginOrgUUID` behavior, under which Claude Code won't start a session that has `ANTHROPIC_API_KEY`, `ANTHROPIC_AUTH_TOKEN`, or `apiKeyHelper`. Choose one per computer: `forceLoginOrgUUID` where nobody needs those keys, or `allowedAdminConsoleOrgUUIDs` (Claude Code 2.1.336 or later) where developers do need them alongside your Enterprise Admin Console. When switching to the second, delete `forceLoginOrgUUID` from the managed settings.